Three bug reports reach the maker of a grant-writing assistant in one week. One customer lowered a job's spending limit below what it had already spent. Another tried to cap a job that began without a limit. A third switched the limit off, then wanted it back. All three got a 400 error.

These are the rules for session budgets in Claude Managed Agents (beta):

* A budget set at or below the session's consumed list cost (its spend at public list rates) is rejected with `budget.max_list_cost must be greater than the session's consumed list cost`.
* A session created without a budget can't have one added.
* A removed budget can't be re-added.

The product should attach a budget when it creates the session and change it instead of removing it. New values, higher or lower than the old cap, should be a cent or more above `usage.list_cost`, because that reported figure is rounded.